**Q: Quickest way to confirm a project doc is really gone, versus me having a typo in the ID?**

List what the project holds right now. The Claude Compliance API exposes that here:

```text
GET /v1/compliance/apps/projects/{project_id}/attachments
```

The 404 `No project document found with the provided id.` covers both a nonexistent ID and a deleted document, so it can't settle the question by itself. Compare your `claude_proj_doc_...` value (the ID format for text project documents) with the current attachments. If the document isn't in the list, it was deleted. When metadata is all you need at that point, its `claude_project_document_uploaded` activity record shows the uploader, the time, and the project, though not the document's name.